**Teammate shutdown in Claude Code agent teams**

Shutdown of a teammate can be slow. A teammate is one of the independent Claude Code instances that a lead session coordinates in an agent team, and it finishes its current request or tool call before it shuts down, which can take time. Slow shutdown is one of the current limitations of agent teams, an experimental feature that is disabled by default.